**Halting all of Claude's work in one project**

To stop what Claude is doing in a Cowork project and hold its reminders and scheduled tasks, open the project's settings, choose **Advanced**, and then choose **Pause project**. Overdue items are treated differently on **Resume**: a thread reminder set by Claude arrives late, but a one-time task more than a day past its time doesn't run and gets turned off. Pausing needs the project coordinator on and Claude Desktop deployed with the organization's own model provider.